An accumulated tool input that ends without its closing brackets may simply have been truncated. Fine-grained tool streaming on the Claude API forwards input fragments as Claude generates them and does not validate them, so a response that ends in the middle of a parameter leaves the client holding incomplete JSON. The stop reason to look for in this situation is `max_tokens`; from there, decide whether to retry with a higher `max_tokens` or repair the partial input.